A team lead who often reads the drift analysis for her households opens a meeting briefing for the first time. The top of the page looks familiar, and she asks whether that is deliberate.

Both documents come from Anthropic's Claude for Financial Advisors plugin, and they do share an opening. The prep doc built by the `/pre-meeting` skill starts with two unnumbered sections, **Executive Summary** and **Data Note**, the same pair that opens the drift analysis of the `/portfolio-rebalance-review` skill. The Executive Summary is two or three sentences for the advisor to read before walking in. The Data Note gives provenance for everything below it. The numbered sections follow these two, beginning with Client Snapshot.